**Q: How was token-efficient tool use switched on for Claude 3.7 Sonnet? Which platforms?**

It was enabled with a beta header. Per Anthropic's March 13, 2025 announcement, developers added this header to a tool use request with Claude 3.7 Sonnet:

```
token-efficient-tools-2025-02-19
```

Developers working through the SDK had one more requirement: they needed to use the beta SDK with `anthropic.beta.messages`. Token-efficient tool use is a way for Claude 3.7 Sonnet to call tools while consuming fewer output tokens. At the time of the announcement it was in beta on three platforms: the Anthropic API, Amazon Bedrock, and Google Cloud's Vertex AI.